Talking points for an upcoming client or team conversation can come straight from a report. Once Claude is pointed at the report, it calls out the notable activity and prepares those points. Orion labels this use "Review a report," and it is one of the things advisors, advisory teams and operations staff can do with the Orion plugin, which brings Orion Connect portfolio data and the Redtail CRM together in Claude.